**History-editing check: models enforced for every account**

The history-editing check in the Claude API applies to all accounts on four models: Claude Opus 5.6, Claude Sonnet 5.6, Claude Fable 5.2 and Claude Mythos 5.2. It matters to the beta advisor tool, which lets one model consult another, because removing that tool or changing its `model` or `caching` mid-conversation invalidates earlier thinking blocks. On these four models such a request returns a 400, unless `thinking.block_binding.prefix_mismatch_behavior` is `"drop_block"` (beta `thinking-binding-controls-2026-08-01`) on that request and on every later one.